The owner of a small accounting practice noticed that her assistant uses Claude Opus 4.7 while she uses Claude Opus 4.8. She is considering asking him to switch so that his answers reflect more recent news.

For that purpose, the switch changes nothing. Claude Opus 4.8 and Claude Opus 4.7 have the same knowledge cutoff, the date up to which a model's training data runs: each was trained on data up until January 2026. Both may be unaware of anything that happened after January 2026, and questions about such events may get inaccurate answers from either one. If she wants an Opus model with later training data, the dates to compare are Claude Opus 5 at May 2026, Claude Opus 5.5 at June 2026 and Claude Opus 5.6 at October 2026.